**I saved every response `id` from my Claude conversation so that I could rewind to any of them like checkpoints. Will that work?**

Those ids aren't checkpoints. A message thread, in beta on the Claude API with the header `message-threads-2026-08-12`, is append-only, and each response `id` can serve as `previous_message_id` a single time. The one to continue from is always the latest.

For a rewind, an edit, or a branch, use your own stored copy of the messages. Cut or change the history as you like, then send it in full with `system`, `tools`, and `"thread": {"type": "create"}`. That opens a new thread, and its response `id` becomes the starting point for the following turn.